A project coordinator spends her mornings slicing each assignment into small, tightly specified steps so an agent can handle them. She wonders whether that preparation will always be needed.

Rakuten's Yusuke Kaji did the same until Claude Fable 5. "Before Fable, we had to break work into well-defined chunks for the agent to execute," he said in Anthropic's July 2026 article. With Fable 5 he could hand over a whole task and run several at once.

The reason lay in what happened mid-run. In Rakuten's experience, Claude Fable 5 reflected at each step, caught a bad early assumption, and found its own way back to first principles without anyone steering it. Because the model self-corrected, sign-off became feasible for the first time, and the unit of work Kaji delegated shifted from the task to the decision.